**Briefing: the three drivers of Claude Code session cost**

In Claude Code nothing is sent to the model just once. Each file Claude reads and each command output travels again with every subsequent turn. Caching makes those repeats cheap without making them free. Lydia Hallie, writing on August 14, 2026 in "Maximizing the value of your Claude Code sessions", calls the following three factors "the whole cost model of a session".

**How many tokens end up in the context.** Some are present from launch: tool definitions, the system prompt, CLAUDE.md and other startup content, all visible by running `/context` in a fresh session. Hallie suggests limiting CLAUDE.md to specific instructions, relocating workflow-specific ones to skills because skills load only on use, and disabling unneeded MCP servers through `/mcp`.

**How many turns they stay there.** Turn 40 re-reads the 39 turns before it, so a single long session is more expensive than a few short ones doing the same work. Her rule is `/clear` for a new task and `/compact` once the earlier part of the current task is finished. Unattended turns count as well: a `/loop` runs as a full turn with its host session's entire conversation, and misses the cache if more than an hour has gone by since the previous turn. A fresh session in another terminal is the recommended place for it.

**How many contexts run at once.** A subagent is a separate context window with its own system prompt, the tools and CLAUDE.md, but no access to the main conversation. It returns only its answer and discards everything else. It pays for its own turns and may re-read what the main session had, so it is worthwhile for high-output jobs such as going through a log and mere overhead for small ones.